Tobias is on call for an internal platform team. His pager fires whenever the nightly code review reports concerns, and he cannot tell a minor issue from a serious one without opening the log.

He runs the Claude Cookbook's scheduled repository reviewer, a Python recipe built on the Claude Agent SDK. The reviewer's replies follow a schema passed through `output_format`, so Tobias can add the field his alerts need: a severity on each finding. The reply then comes back validated against whatever he declares.

The definitions exist in two places. The recipe's notebook has its schemas and the readers that go with them, and the companion script that cron runs, `scheduled_review.py`, carries its own copy of both. When Tobias customizes either copy, he must change the other too. Editing only the notebook leaves the scheduled script on its old schema.